**Q: I'm new to this. I tried to clear out every range in our Claude API IP allowlist so I could start fresh, and I got `ip_allowlist_cannot_remove_last_range`. What did I do wrong?**

Your list is enforced, and the Claude API's beta IP Allowlist does not let a list be empty while it is enforced. The error `ip_allowlist_cannot_remove_last_range`, returned with HTTP status 400, reports that rule.

You have two ways forward: add a range so the list isn't empty, or turn enforcement off first. The replace call, `POST /v1/organizations/ip_allowlist`, does not turn enforcement on or off, so it can't handle the second option for you. If your aim is a fresh start, you can send the new list directly, since that call removes any ranges you leave out.